On a bottling line, a C# tablet backend streams Claude's shift-handover summary to the incoming supervisor. It catches `AnthropicApiException`, which handles failed HTTP responses, but an error sent inside an already running stream goes unhandled.

The Claude API can report an error over server-sent events after it has returned a 200, and the Claude C# SDK gives that case its own class, `AnthropicSseException`. To handle stream error events and ordinary error responses in one block, catch `AnthropicServiceException`, which covers both. If the connection fails before any response comes back, the exception is `AnthropicIOException`. All three are in `Anthropic.Exceptions`.

```csharp
try { await StreamHandover(); } // the app's streaming method
catch (AnthropicServiceException) { /* error response or stream error event */ }
catch (AnthropicIOException) { /* no response ever arrived */ }
```

A connection that drops mid-stream is different again: it throws .NET's `System.IO.IOException`.